"My Claude-powered app needs to get better, but I have nothing that scores it. Where do I start?" Not with edits: a change made without a measurement is only a hope, since nothing shows whether it helped. The first job is to produce an eval script and run it for a baseline score, which is what `/claude-api build-eval` is for. Once the script and the baseline number both exist, the iterative improvement loop of `/claude-api hillclimb` can begin.